**I blocked `git.example.com` in my self-hosted Agent Proxy hook, so that machine is now unreachable from sessions, right?**

Not necessarily. The request hook, the executable that can block or answer requests passing through the self-hosted Agent Proxy, receives the host name or IPv4 address that the client sent. A rule written for `git.example.com` therefore covers that one name and nothing else. A request that reaches the same server by its IPv4 address or under another name doesn't match the rule.

When the block has to cover the server itself, turn the logic around. Have the hook pass only the hosts you list, and block every other host.